# Design note: prompt injection and web reach in Claude Cowork

Prompt injection is an attack in which instructions planted in content, such as a web page or a file, try to steer what the model does. Claude Cowork has unique risks because it is agentic, meaning that it takes actions on a user's behalf, and because it has internet access. Anthropic's safety measures include model training and content classifiers. Even with them, the risk of a prompt injection attack is non-zero, so Team and Enterprise organizations have further precautions at two levels.

**What users do.** Four practices are recommended for everyone who runs Cowork tasks:

- Keep files with sensitive information out of the access granted to Claude.
- Watch Claude's work for suspicious actions.
- Restrict browser and web access to trusted sources.
- Report suspicious behavior immediately.

**What owners control.** An organization's network egress permissions, its rules for outbound access, apply to Cowork but leave some paths to the web uncovered. Web search and Claude in Chrome are two of them, and each has its own off switch for Team and Enterprise owners. Web search is turned off for Cowork and Chat in **Organization settings > Capabilities**. Claude in Chrome is turned off in **Organization settings > Claude in Chrome**.

**How web fetch is bounded.** The web fetch tool is also exempt from egress permissions. It runs server-side, and what it can retrieve is limited to search results and to URLs that the user has shared.